A private address is one of two ways Claude Code accepts a Claude apps gateway; the other is a public block declared in `gatewayInternalNetworks`. With the private option, the gateway sits behind an internal load balancer or a VPN, and its hostname resolves only to private addresses, such as RFC 1918 ranges or the CGNAT range `100.64.0.0/10`. This option places no requirement on users' machines, which can be on any address.